**Q: "Multiplayer agent": what does that mean?**

It is the term Anthropic uses in its June 24, 2026 article "Building effective human-agent teams" for AI models that work with many different humans at the same time. In one respect they resemble regular agents: they have their own memory and skills. Anthropic names two differences. Multiplayer agents have their own credentials, and they live in the places where work happens. At Anthropic, that means team collaboration tools like Slack. The article's example is a team of humans and agents analyzing a dataset together in Slack.